**Frontend and backend repos in one Managed Agents session**

When a project is split across repositories, one Claude Managed Agents session can mount them together. For example, `https://github.com/org/frontend` can sit at `/workspace/frontend` while `https://github.com/org/backend` sits at `/workspace/backend`. This works because each repository is declared as a separate session resource, carrying a URL, a mount path and an authorization token of its own. In Java, each one is built with the beta class `BetaManagedAgentsGitHubRepositoryResourceParams`.